Correcting one sentence or one number in an agent's memory is not a job for a Claude Managed Agents dream, the research preview feature on the Claude API that reorganizes memory stores. Putting a command like "fix the count in section Z" into the dream's `instructions` field usually has no effect, because the pipeline synthesizes from its inputs rather than editing text line by line. The tool for such precise changes is the Memory Stores API, used on the output store the dream produced.